A developer at a small game studio is asked by his lead to explain what a Claude add-on for their file service would actually bring in before the team adopts it. The studio already stores files on Pinata, and the lead wants a plain list of parts.

The answer is short. The Pinata plugin for Claude, made by Pinata, bundles two components. The first is the Pinata MCP server. The second is a skill named `pinata`. The marketplace listing on claude.com states the pairing directly: "the Pinata MCP server plus the pinata skill".

Together, these two pieces make up a plugin whose stated purpose is to upload, share and manage files on Pinata from Claude. The developer can report that the one plugin includes both the server and the skill, and that the listing is marked "Anthropic verified".